`AudioContent` is the Model Context Protocol (MCP) type, in schema version 2026-07-28, for audio provided to or from an LLM. Three fields are required: `type`, fixed to `"audio"`; `data`, a string holding the base64-encoded audio; and `mimeType`, the audio's MIME type. `annotations` (optional annotations for the client) and `_meta` may be added or left out.

```ts
interface AudioContent {
  type: "audio";
  data: string;
  mimeType: string;
  annotations?: Annotations;
  _meta?: MetaObject;
}
```